**Q: I assumed I could grab the media stream as soon as my Zoom Video SDK client exists and join the session afterwards. But my `stream` variable is `undefined`. Did I get that wrong?**

Yes, the order is reversed. In the Zoom Video SDK for web, `client.getMediaStream()` returns `undefined` or `null` when it runs before `join()` has completed. The Zoom plugin's Video SDK troubleshooting guide (anthropics/knowledge-work-plugins) shows the mistake beside the fix:

```javascript
// WRONG
const stream = client.getMediaStream();  // undefined!
await client.join(...);

// CORRECT
await client.join(...);
const stream = client.getMediaStream();  // Works!
```

The `await` matters, because the join has to finish before the stream is requested. The full lifecycle is `createClient() → init() → join() → getMediaStream()`.